An identity administrator at a manufacturer received two screenshots on the same day, each with a different login error code. Both came from Claude Desktop on 3P with Microsoft Foundry, using in-app Entra ID sign-in.

Both errors concern the `user_impersonation` permission on the app registration, found under **App registrations** in the Microsoft Entra admin center.

- `AADSTS650057` means the permission is missing from the app registration. Add it under **API permissions**.
- `AADSTS65001` means neither an administrator nor the user has consented to the permission. Select **Grant admin consent** on the **API permissions** page, or, if the tenant allows user consent, have the user accept the consent prompt.

The first code calls for adding the permission, and the second calls for approving it.